**Moving time by an amount or to a moment in a Claude Code mod test**

A QA engineer is testing a Claude Code mod, plugin code that hooks into Claude Code's events. It should act at the one-second mark and again at five seconds. He keeps subtracting in his head to work out each step, and he wonders whether he needs a pause before each check.

The mock clock in `claude-code/testing`, a clock the test controls, offers two ways forward:

```typescript
const clock = mock.clock(on) // time is 0
await clock.advance(1000)    // time is 1000
await clock.set(5000)        // time is 5000
```

`advance` moves forward by a number of milliseconds and runs every timer that comes due. `set` moves forward to the given value, the way `advance` would. No pause is needed after `advance`: it resolves once the due timers have run, so an `expect` on the following line sees their effect.